Anthropic's proxy has three jobs in an MCP tunnel on Claude Platform (research preview). It terminates inner TLS, the encrypted session that begins at Anthropic's back end. It validates that upstream IPs fall within an allowed range. It routes each request by hostname to an upstream MCP server, meaning an MCP server in your private network. The proxy runs inside your network as one of two containers, next to the cloudflared connector.